A Windows Zoom Video SDK app can send a chat message to the whole session or privately to one participant. The group message goes out with `sendChatToAll(L"...")` and the private one with `sendChatToUser(user, L"...")`. Incoming chat events are handled by overriding `onChatNewMessageNotify` in the delegate, the class that receives SDK events. Per the video-sdk skill of the partner-built Zoom plugin (Anthropic's knowledge-work-plugins repository), both sending calls live on the singleton that `sdk->getChatHelper()` provides, `IZoomVideoSDKChatHelper`.

```cpp
sdk->getChatHelper()->sendChatToAll(L"Hello everyone!");
sdk->getChatHelper()->sendChatToUser(user, L"Private message");
```